**What should I grep for in a TypeScript codebase to find leftovers of the tool runner's old compaction feature?**

Search for two strings before moving to `@anthropic-ai/sdk` 1.0.0, the first version on Claude API version `2026-10-21`.

The first is `@anthropic-ai/sdk/lib/tools/CompactionControl`. That module is removed, so delete its imports. The second is `compactionControl`, the option once passed to `client.beta.messages.toolRunner`. It isn't part of the tool runner's parameters type, so TypeScript reports any remaining use as an unknown property.

Both belonged to client-side compaction, where the client sent an extra request to summarize the conversation. Server-side compaction replaces it. Use the `compact-2026-01-12` beta with a `compact_20260112` edit in `context_management`, or call `runner.compactBeforeNextTurn()` to pick the moment yourself.